# Worked example: three Claude Tag API updates that lacked a field

An administrator at a Claude Enterprise organization edits a Bundle through the Claude Tag API, which is in beta and needs `anthropic-beta: experimental-claude-tag-2026-10-21`. The Bundle holds repository access and credentials. Three requests fail with status `400`, and each succeeds past that error once a missing field is supplied.

**First request: raising access.** The Bundle has read-only access to the team's website repository. The administrator adds it to `repositories`, the write access list, and sends that list alone. The code is `repository_read_only`, and `error.details.repositories` lists the entry. Because write access is the goal, she sends `read_only_repositories` along with `repositories`. Had the entry been a mistake, dropping it would have kept the repository read-only.

**Second request: lowering access.** Another repository is writable and should become read-only. She adds it to `read_only_repositories` and sends only that list. The API returns `repository_writable`, since the Bundle grants write access to what the entry names. Sending `repositories` too makes it read-only. Dropping the entries in `error.details.repositories` would leave write access in place.

**Third request: widening a credential.** She updates a credential so that it matches more requests, but leaves the secret out. The code is `credential_auth_required`. An update must include the secret in `auth` when it lets the credential match more requests or changes another field of `auth`. She resends it with the secret.

Field names vary by SDK language. C# and Go use `Repositories`, `ReadOnlyRepositories` and `Auth`, while Java and PHP use `readOnlyRepositories`.